Running a small skincare shop, Tomás asks Claude for a short UGC (user-generated content) clip of his new serum and doesn't care which video model makes it. Which one should be the starting point?

In the QuickDesign skill from the anthropics/claude-plugins-community repository, the answer is `seedance-2.0-r2v`, Seedance 2.0 reference-to-video, or R2V. The skill calls R2V "the universal default for everything UGC," so a request like his, with no model named, goes to R2V as long as R2V is available in the registry.

The skill also carries a card for `seedance-2.0-i2v`, Seedance 2.0 Image-to-Video, but that card is not a second default. By its own description, it exists so the agent recognizes when, rarely, i2v is the right call and can document why. Under "When to use" it begins with "Almost never."